A Claude Platform OAuth app does two visible things for the product that it registers with Anthropic. It gives the product a client ID, and it supplies what customers are shown on Claude's approval page at `auth.claude.com`: the app's name, its logo, and what it asks for. An Admin of the developer's Claude organization creates the app in the Claude Console. Claude Platform OAuth is a beta service, and its behavior can change during the beta.